`api/agent_config.py` holds the two agent configs of the telecom example in Anthropic's anthropics/commerce-agents repository, one for the shopping agent and one for the merchant agent. The shopping config turns on `enable_disclosures` and keeps the default `domain_rules` on account values. The merchant config puts the regulated fee fields in `protected_fields`.